**Two replies compared: `user.tool_confirmation` and `user.custom_tool_result`**

During a Claude Managed Agents session, a Ruby client sends two kinds of tool-related events back through `client.beta.sessions.events.send_` (the trailing underscore avoids shadowing `Kernel#send`). One carries a decision and the other carries output. Both point at an earlier event by its `id`, under different field names.

| | `user.tool_confirmation` | `user.custom_tool_result` |
|---|---|---|
| Carries | permission to proceed, or refusal | what your tool produced |
| ID field | `tool_use_id` | `custom_tool_use_id` |
| Payload | `result`: `"allow"` or `"deny"` | `content` blocks |

**The decision.** Events of type `:"agent.tool_use"` and `:"agent.mcp_tool_use"` give the tool's name in `event.name`. If `event.evaluated_permission == :ask`, the call is on hold. That happens under the `always_ask` permission policy, and under `auto` when no determination was made.

```ruby
client.beta.sessions.events.send_(
  session.id,
  events: [{type: "user.tool_confirmation", tool_use_id: event.id, result: "allow"}]
)
```

The choice of `result` belongs to logic that you write, either a prompt to a person or a rule of your own. It should return `"deny"` when nobody is watching the run, and it must never allow every paused call.

**The output.** For a custom tool, one that your application executes, the ID comes from the `agent.custom_tool_use` event.

```ruby
client.beta.sessions.events.send_(
  session.id,
  events: [{
    type: "user.custom_tool_result",
    custom_tool_use_id: "sevt_abc123",
    content: [{type: "text", text: "All 42 tests passed."}]
  }]
)
```

Permissions apply here as well. Inspect `evaluated_permission` on the custom tool event before doing anything else. With `ask`, confirmation precedes execution. With `deny`, do not run the tool and do not send a result.